The Client ID Metadata Documents flow in Model Context Protocol (MCP) version 2026-07-28 starts its OAuth exchange with an authorization request from the MCP client, carrying the metadata URL as `client_id` plus a `redirect_uri`. The authorization server authenticates the user, detects the URL-formatted `client_id`, and fetches the document with a GET request. It then validates that `client_id` matches the URL, that `redirect_uri` is in the allowed list, that the document structure is valid and, optionally, that a trust policy allows the domain.